**Making a preserved-thinking migration's numbers trustworthy**

A before-and-after comparison for Claude API history fixes needs a change that can be isolated and a unit that does not inflate. For isolation, avoid bundling: two causes repaired together cannot be credited or rolled back individually, hence one cause per diff, followed by a new measurement. For the unit, remember that a single invalidated `thinking` block keeps failing on each subsequent request, which makes long conversations look worse. The stable unit is the conversation with a first break, reported with its turn.